The `secret_store.mount` setting (`CMA_SECRET_STORE__MOUNT`) is the path of HashiCorp Vault's KV version 2 secrets engine and defaults to `secret`. Like every Vault setting of a self-hosted Claude Managed Agents server, it applies only with `secret_store.type: hashicorp_vault`. The required connection setting is `secret_store.address` (`CMA_SECRET_STORE__ADDRESS`), Vault's `https://` URL. `secret_store.namespace`, the Vault Enterprise namespace holding the mount and login method, has no default. Neither does `secret_store.ca_cert_file`, the path of a PEM file with the certificate authority that signed Vault's certificate.

```yaml
secret_store:
  type: hashicorp_vault
  prefix: cma/
  address: https://vault.example.com
  mount: kv
  token_file: /run/vault/token
```